A Claude Messages API request with a top-level `cache_control` may end up with its cache breakpoint on an earlier block than the final one, with no notice given, or may not be cached. Both outcomes follow from how automatic prompt caching handles an ineligible last block: it searches backward for the closest block that can hold the breakpoint, and it skips caching if the search turns up nothing.